**`getCommandClient()` and setup order in the Zoom Video SDK for Web**

`getCommandClient()` returns the client for the command channel, which carries custom messages between participants in one Zoom Video SDK session. The Zoom plugin's Web command channel guide, in Anthropic's knowledge-work-plugins repository, ties unreceived commands to two mistakes: this method was not called after join, or listeners were registered before join. Its fix is a fixed sequence of joining the session, calling `getCommandClient()`, and only then registering listeners.

```javascript
await client.join(topic, jwt, userName);
const cmdClient = client.getCommandClient();
client.on('command-channel-message', (payload) => { /* ... */ });
```